Grace builds a release agent for a mobile team. She wants it to know that the staging branch is frozen this week, so her callback returns a note saying so. The agent carries on as though it had never been told.

Her note went into the wrong field. In the Claude Agent SDK, hooks are callbacks that run on agent events and return an output object. The `systemMessage` field in that output shows a message to the user, not to the model, so the agent never received her text as context.

To pass information to the model, the hook returns `additionalContext` instead. Grace moves the freeze notice into `additionalContext` and keeps `systemMessage` for text aimed at the person running the release. On Claude Code v2.1.227 or later, a `systemMessage` can surface in the message stream as an `SDKInformationalMessage`, depending on the event.